To feel responsive, a school district's messaging bot starts sending a text to all parents the instant its agent requests one, and only afterward inspects the rest of the event. A broadcast that was supposed to wait for approval has already gone out.

The order of operations is the bug. With Managed Agents (reached through `client.Beta` in the Go SDK), a request for a custom tool, which the district's own code runs, is an `agent.custom_tool_use` event with an `evaluated_permission`. Reading that value comes first, ahead of executing anything or returning a result. When it is `ask`, the call must be confirmed, and only then does the application run the tool. When it is `deny`, the tool is neither run nor answered.

The Go SDK's session tool runner does not send confirmations. An application that uses it keeps the `ask` branch in its own event loop.